**The 72-hour update enforcement window in Claude Desktop**

Claude Desktop's enforcement window is the limit on how long a downloaded update can stay uninstalled. Once 72 hours have passed since the download, the app waits for 10 minutes of user inactivity and then restarts itself. A notification appears one minute ahead of that restart. The enforcement is always on. Its clock advances only while the app is open and the computer is awake. The enforced restart also waits while Claude is working on a task or the update server gives no answer.